Wren is a solo developer who lets Claude Code work on a recipe app. She wants limits on which files and websites it can reach, but she has never written a Dockerfile and doesn't want to maintain container images for a side project.

Anthropic's sandbox-runtime (https://github.com/anthropics/sandbox-runtime) fits her case. It provides lightweight isolation without containers by enforcing filesystem and network restrictions at the operating-system level. Its main advantage is simplicity: it requires no Docker configuration, container images or networking setup, and the proxy and filesystem restrictions are built in. For many single-developer and CI/CD use cases, it raises the bar significantly with minimal setup. Wren should know its scope, though. Containers and VMs are the options for Claude Code and Agent SDK deployments that require stronger isolation.